**If I add a 21st image to a Claude API request, is it only the extra one that has to be smaller?**

No, the rule covers the whole request. Up to 20 images, each may measure as much as 8000x8000 px. With more than 20, a tighter dimension limit applies to every image in that request, so a large photo that was fine as image number one can now be refused.

The refusal is an `invalid_request_error`. Its message refers to "many-image requests" and states the current limit in pixels, which tells you what to resize to. To stay under the limit on all platforms, keep each image's width and height at 3,000 px or less, or send no more than 20 image and document blocks.